Priya builds an internal coding assistant on the TypeScript Agent SDK and has added an undo button that rolls back the files Claude edited. The button currently shows "Done" whatever happens, and her teammates want to know what actually changed.

The answer is in the value that the `rewindFiles()` operation produces, a `RewindFilesResult`:

```typescript
type RewindFilesResult = {
  canRewind: boolean;
  error?: string;
  filesChanged?: string[];
  insertions?: number;
  deletions?: number;
  skippedLinks?: number;
};
```

Only `canRewind` is required. The `error` string, the `filesChanged` string array and the three numbers `insertions`, `deletions` and `skippedLinks` are all optional, so her code has to handle each one being absent. Priya checks `canRewind` first, displays `error` when it is present, and otherwise lists `filesChanged` beside the insertion and deletion counts. `skippedLinks` needs Claude Code v2.1.216 or later.